**Does an MCP server only work with Claude for Desktop?**

No. A Model Context Protocol (MCP) server is able to connect to any MCP client, including one that a developer builds. The impression that Claude for Desktop is required may come from the introductory weather example, where a server offering the tools `get_alerts` and `get_forecast` is hooked up to that app. Claude for Desktop serves as the host there purely to keep things simple. The example comes from the tutorial titled "Build an MCP server" in the 2026-07-28 version of the MCP docs.